**When did Opus 4.7 come out, and how long do I have before it goes away?**

Claude Opus 4.7 was released on April 16, 2026. Anthropic's retirement commitment for the model is "not sooner than April 16, 2027", one year after the release date. Read that date as a floor: it is the earliest day on which Claude Opus 4.7 could be retired, and it is not an announcement that retirement happens on that day. The model's current status is "Active (legacy)", so it remains available, although Anthropic recommends that developers consider moving to Claude Opus 5.6, the current Opus model.